Going deeper on a diagram in a Claude conversation does not replace the diagram already on screen. The next one is added underneath, and scrolling moves between the earlier drawing and the new one. The controls that do this are the follow-up buttons along the bottom of Claude's inline visuals, a beta feature that works for every plan in the Claude desktop apps and on claude.ai in a browser and has not reached mobile yet.